The header value `resumption-2026-10-08` switches on Resumable Messages, a Messages API beta in which one assistant turn can pause and then finish in a later request. It goes in the `anthropic-beta` request header:

```http
anthropic-beta: resumption-2026-10-08
```

No other beta header is listed as required for the feature. A request that enables Resumable Messages also includes `resumption` of type `enabled`. On the Claude API, Claude Opus 4.8 and Claude 5 and later models support the beta, while a cloud platform might support fewer models.